A plain `Error` thrown from a tool's `run` function is handled by the beta tool helpers of the Anthropic TypeScript SDK: its message is converted to a text content block. `run` is the function that executes a tool, such as one defined with `betaZodTool`. The SDK also has a dedicated class for reporting tool failures to the model, `ToolError`, and the conversion applies when an ordinary `Error` is thrown in its place.

```typescript
run: async (input) => {
  throw new Error("Page failed to load");
}
```